"Less scaffolding, more curation" is the phrase Anthropic uses for what is happening to prompting with Claude 5 generation models: it is converging with context engineering. Anthropic describes context engineering as a growing part of work with large language models and treats prompt engineering as its essential building block. Both statements come from the claude.com article titled "Best practices for prompt engineering for 2026."